L'Oréal built a multi-agent system, meaning a system in which several AI agents cooperate, with Claude at the core. As Anthropic describes it in its article on retail AI transformation, the system orchestrates 15+ specialized agents. Those agents work together to transform user questions into insights and visualizations for 44,000 employees across 150 countries.